**Q: The `Run` delegate on my C# Claude tool takes two parameters. What do I do with each when the tool calls a remote API?**

In the C# SDK's beta tool runner, `toolUse` carries the arguments Claude supplied, which you read from `toolUse.Input`. The `cancellationToken` can be passed along to your outbound call. Wrap that call in a try/catch for `HttpRequestException`, log the failure there if you want to inspect it, and throw `BetaToolError` with the text Claude should see. The runner returns it as a tool result with `is_error: true`.

```csharp
Run = async (toolUse, cancellationToken) =>
{
    try
    {
        return await CallExternalWeatherService(
            toolUse.Input["location"].GetString()!,
            cancellationToken
        );
    }
    catch (HttpRequestException ex)
    {
        throw new BetaToolError($"Weather service unavailable: {ex.Message}");
    }
},
```

`Run` is a property of `BetaRunnableTool`, and `CallExternalWeatherService` is your own method.